Ana writes a Model Context Protocol (MCP) reporting tool for a travel agency, with arguments for region, date range, sort order and a free-text note. Having learned that arguments can be copied into HTTP headers, she plans to mark all of them just in case.

SEP-2243, created 2026-02-04 for MCP's Streamable HTTP transport, advises restraint. Tool authors SHOULD limit `x-mcp-header` annotations, which mirror a parameter into a header, to parameters that provide clear infrastructure benefits. Mirroring exists so that load balancers, proxies, rate limiters and firewalls can act without parsing the body, and deployments may cap header size or the number of custom headers.

Ana's load balancer routes by region and uses nothing else, so she annotates that one property:

```json
"region": {
  "type": "string",
  "x-mcp-header": "Region"
}
```

The other arguments stay in the body only. Later protocol changes appear in the current MCP specification.